# Memo: Picking a Platform for a Workspace-per-Tenant File Store

**To:** Platform engineering
**About:** Where to run a multitenant product that stores customer files with the Claude Files API

**Availability.** The Files API, which stores uploaded files for reuse by `file_id`, is stable on four platforms: the Claude API, Claude Platform on AWS, Claude Models on Google Cloud (Anthropic managed), and Microsoft Foundry (hosted on Anthropic). Release status does not separate these options.

**Planned layout.** Each tenant receives its own workspace. The workspace is the isolation boundary for files, so this layout gives a tenant's data hard isolation from all other tenants.

**Capacity.** An organization can have up to 1,000 workspaces by default. A forecast of 600 tenants fits under that figure. A forecast of 1,400 does not, and would call for contacting our account team.

**Access control on two cloud platforms.** On Claude Platform on AWS and on Claude Models on Google Cloud (Anthropic managed), the cloud provider's IAM governs access to workspaces, and the two behave differently:

| Platform | How IAM relates to a workspace |
| --- | --- |
| Claude Platform on AWS | An IAM policy can name a workspace to grant or deny access to it. |
| Claude Models on Google Cloud (Anthropic managed) | An IAM role applies to every workspace in the Google Cloud project. |

On Google Cloud, placing several tenant workspaces in one project therefore does not limit who can read, use or manage their resources, files included.

**Action.** Before depending on workspaces to separate tenants on either of those two platforms, review how access works on that platform.